No deadline entry is exempt from the rules for computing time, and which rules govern depends on the court. In federal court the references given are FRCP 6(a) and 6(d). In Illinois courts they are 735 ILCS 5/1-109, Supreme Court Rule 12 (which covers service-method extensions) and the local rules of whichever circuit court has the matter. This reminder is in `IL.md`, the Illinois plausibility-bands file of the Claude for Law School Clinics plugin in Anthropic's claude-for-legal repository.